**One retention window for every team in Claude Enterprise**

The retention window in Claude Enterprise, the period for which conversation content is kept before automatic deletion, is set once for the whole organization. If a regulated function needs a shorter window than the rest of the organization would like, the shorter window is what everyone gets. The people running the rollout should name that trade-off to the affected teams so they are aware of it.